What address does your MCP server's hostname point to, as seen from where the Claude Enterprise MCP tunnel runs? For a Helm install, ask from a pod in the cluster. In other cases, ask on the proxy's host. For a server named `docs-mcp.example.corp`, the lookup is:

```bash
dig +short docs-mcp.example.corp
```

This lookup is the diagnostic step for the proxy log message `IP validation failed`.